**First dollars out, last dollars touched**

Short of funds for a complete comparison of Claude API speed changes, a team starts with measurements taken from single requests, logs and counts, and caching leads among them. Screening the model, effort and thinking combinations in a quick first pass comes second. One sum is protected throughout, and the plan shrinks before it does: enough for a fresh full pass over the eval and for two rounds in which every kept change is removed once. In a measured latency search, this is the money held back for the final re-run.